**Q: `claude -p --resume` drops plan mode on a session that ended in it. Checklist?**

Claude Code keeps plan mode on a `claude -p --resume` or `claude -p --continue` run only if every one of these is true:

1. You pass `--permission-prompt-tool` and don't pass `--permission-prompts none`, which lets Claude Code present the plan for approval.
2. `permissions.denyInsteadOfPrompting` isn't on.
3. Neither `--permission-mode` nor `--dangerously-skip-permissions` is on the command line.
4. `--fork-session` isn't on the command line.
5. The run wasn't started through channels.
6. No deny rule removes the `ExitPlanMode` tool.

You also need Claude Code v2.1.246 or later. If any condition fails, the run starts in the permission mode a new `claude -p` run would use.